**New to this. If I run the sector command from the anthropics/financial-services equity-research plugin and forget to name an industry, it's meant to ask me, right?**

Right. The sector command in the equity-research plugin of Anthropic's anthropics/financial-services repository, which creates a sector overview report, covers both cases in its file `commands/sector.md`:

```
If a sector is provided, use it. Otherwise ask the user which industry to cover.
```

When you supply a sector as the command's argument, Claude is told to use that sector for the report. Leave the argument out, and the instruction is for Claude to ask you which industry to cover. The command's argument hint, "[sector or industry]", indicates what to type if you want to name the industry up front.